In Anthropic's product-management plugin, the synthesize-research skill takes a position on user research data that contradicts itself. It describes such contradictions as "interesting, not inconvenient." The reason it gives is that conflicting data often reveals distinct user segments, that is, separate groups within the user base. The skill says this happens often, not in every case.